**Why cloud features can be missing in a HIPAA-enabled Claude organization**

Members of a HIPAA-enabled Claude Enterprise organization may find cloud features unavailable, including Cowork in the cloud, Claude Code Remote Control, and Claude Code cloud sessions. That follows from a step that gives Business Associate Agreement (BAA) coverage to Cowork in Claude Desktop and to Claude Code in the terminal and Desktop's Code tab. Once the Primary Owner has taken the step, they have no way to undo it. Currently limited to organizations with an Anthropic account team, the step is applying the HIPAA configuration to Claude Code (local mode) and Cowork (local mode).